**Q: My MCP server returns long stack traces on failure. How much of that does Claude actually see in Claude Code?**

For a call that completes in the foreground, a result marked `isError: true` reaches Claude as the tool's error message, made from the result's text. Once that text runs longer than about 11,000 characters, Claude Code shortens it. Only the first 5,000 and last 5,000 characters are kept, and a marker between them says how many characters were removed.

With a very long trace, the middle is the part that disappears, so put the details Claude needs near the start or the end of the error text, or keep the message under about 11,000 characters.